**Web search billing**

The web search tool in the Messages API carries a charge of its own. Each search that Claude makes is billed on top of what the developer pays for tokens. A request in which Claude searches several times therefore incurs a charge for every one of those searches, in addition to the request's token cost. Token usage alone does not describe the full price of a request that uses `web_search`.